**`rooms_account_settings` scopes in Zoom CRC**

The resource `rooms_account_settings` covers the Cisco/Polycom Room Account Setting in Zoom's Conference Room Connector (CRC). According to the Zoom plugin's granular OAuth scopes reference, the Get endpoint for this setting uses the `read` action and the Update endpoint uses the `update` action, each at the `admin` or `master` level:

```
crc:read:rooms_account_settings:admin
crc:read:rooms_account_settings:master
crc:update:rooms_account_settings:admin
crc:update:rooms_account_settings:master
```